`azure.scope`, under `inference.credentials` with `supplier: azure`, identifies the app registration of a model gateway that checks Microsoft Entra ID tokens. On a self-hosted Claude Managed Agents server, its value is the registration's application ID URI or application ID with `/.default` appended. Put only the gateway's own registration here. A token for some other resource would allow whoever runs the gateway to act as the server at that resource.

```yaml
inference:
  credentials:
    supplier: azure
    azure: { scope: "api://11111111-2222-3333-4444-555555555555/.default" }
```